**`tool_addition` by value instead of by reference**

`tool_addition` is the block in a `role: "system"` message that offers a tool to Claude partway through a Messages API conversation. With the beta header `inline-tools-2026-09-15`, the block can hold a tool's complete definition in place of a pointer to an entry in `tools`. This suits tools that were unknown when the conversation began and tools whose schema changes later. The header is accepted on the Claude API, Claude Platform on AWS, Claude Models on Google Cloud (Anthropic managed) and Microsoft Foundry.

```json
{
  "type": "tool_addition",
  "tool": {
    "type": "tool_definition",
    "definition": {
      "name": "db_query",
      "description": "Run a read-only SQL query against the analytics database.",
      "input_schema": {
        "type": "object",
        "properties": { "sql": { "type": "string" } },
        "required": ["sql"]
      }
    }
  }
}
```